# Scopes for five further Zoom report endpoints

Beyond meeting, webinar, user and billing reports, the Zoom plugin for Claude (partner-built, in anthropics/knowledge-work-plugins) maps five more report endpoints to granular OAuth scopes in its `granular-scopes.md` reference. The scope name does not always repeat the endpoint name: upcoming events reports, for instance, use the resource `upcoming_meetings_webinars`. Every string below is completed with a suffix of `:admin` or `:master`.

```
Get upcoming events reports           report:read:upcoming_meetings_webinars
Get history meeting and webinar list  report:read:list_history_meetings
Get remote support report             report:read:remote_support
Get operation logs report             report:read:operation_logs
Get telephone reports                 report:read:telephone
```